**Experiment plan: one outcome, several agents**

*Goal.* Run an identical task through Claude Managed Agents sessions (beta) whose agents use different models, and read the grader's feedback for each. An outcome is a described result plus a markdown rubric that a grader scores the artifact against.

*Candidate models.* Each agent must use a model that outcomes support. From the 4.x generation, those are claude-opus-4-8, claude-opus-4-7, claude-opus-4-6, claude-opus-4-5-20251101, claude-sonnet-4-6 and claude-haiku-4-5-20251001. The remaining supported models are claude-fable-5-2, claude-fable-5-1, claude-fable-5, claude-mythos-5-2, claude-mythos-5-1, claude-mythos-5, claude-mythos-preview, claude-opus-5-6, claude-opus-5-5, claude-opus-5, claude-sonnet-5-6, claude-sonnet-5-5, claude-sonnet-5 and claude-haiku-5-5.

*Constant input.* Every session receives the same event. In the Python SDK, with `client` as the `Anthropic()` client, `session` as an already created session and `RUBRIC` as the rubric's markdown:

```python
client.beta.sessions.events.send(
    session_id=session.id,
    events=[
        {
            "type": "user.define_outcome",
            "description": "Build a DCF model for Costco in .xlsx",
            "rubric": {"type": "text", "content": RUBRIC},
            "max_iterations": 5,
        }
    ],
)
```

Receipt of this event is enough to set the agent working, and the plan sends no user message event afterward because none is required.

*Launch alternative.* To skip the separate events call, place that one `user.define_outcome` event in `initial_events` on the session create request. A single call then both creates the session and begins work toward the outcome. If the experiment runner is rewritten, the same parameter is `InitialEvents` in Go and C#, and `initialEvents` in PHP and Java.

*Platform.* The runs can use the Claude API, Claude Platform on AWS, or Claude Models on Google Cloud (Anthropic managed). Outcomes are in beta on all three, and the beta header is `managed-agents-2026-04-01`.